The Zoho Solo MCP connector, which enables AI assistants to manage day-to-day business operations using natural language, exposes four tools. Its Claude marketplace listing gives their names as follows:

- `ZohoMCP_executeTool`
- `ZohoMCP_getFeatures`
- `ZohoMCP_getSchema`
- `ZohoMCP_listTools`

Every one of the four names begins with the prefix `ZohoMCP_`.